**Q: I already use LlamaIndex in Python for my text pipelines. Is there a worked example anywhere of getting Claude to look at pictures through it?**

Yes. The Claude Cookbook has a notebook titled "Multi-modal", written by Ravi Theja and published on March 8, 2024. It demonstrates `AnthropicMultiModal`, LlamaIndex's Anthropic MultiModal LLM class, which accepts images along with a text prompt for image understanding and reasoning.

The notebook walks through three tasks:

1. Describing an image stored in a local file, using a diagram summarizing the Prometheus paper.
2. Describing an image fetched from a URL, using a screenshot of a benchmark table.
3. Extracting structured output from an image, where stock trade details become Pydantic objects.

All of its code reflects LlamaIndex as of that March 2024 publication date.